**Q: I disabled external browsing in Claude Desktop through managed settings. That shuts off the Claude in Chrome extension as well, doesn't it?**

It doesn't. The `browserExternalPageTools` and `disableBrowserExternalNavigation` managed settings restrict Claude Desktop's built-in browser, which is the Code tab's Browser pane and the same browser in Cowork and chat. Setting either key leaves the Claude in Chrome extension on.

Restricting the extension is a separate step, done with the [Claude in Chrome admin controls](https://support.claude.com/en/articles/13065128-claude-in-chrome-admin-controls). Site allowlists and blocklists you configure for the extension also apply automatically to Desktop's Browser pane.